**Q: I assumed test inputs for a prompt eval all have to be typed out by a person. That sounds painful if I need a lot of them. How many do people use, anyway?**

They don't have to be handwritten. An evaluation dataset, the collection of sample inputs that you merge into a prompt to test it, can be assembled by hand or generated using Claude. As for size, real-world evaluations might have tens, hundreds or even thousands of records. You can begin with far fewer: the worked example in the Claude Academy course "Claude with Google Cloud's Vertex AI" starts with just three questions, including "How do I make oatmeal?" and "How far away is the Moon?".